**Why short commands work on Gmail, Slack, and GitHub**

A user can type "update the doc" or "schedule a meeting" to Claude in Chrome and leave out the click-by-click directions. Brief requests like these succeed because Claude comes with an understanding of how certain widely used sites are navigated, among them Google Docs, Google Calendar, Gmail, GitHub, and Slack. This site-specific knowledge in the extension is called enhanced site navigation.